To test embedded sites in a new build of an MCP App whose connector is already listed in the Connectors Directory, serve that build at its own address. Reusing the listed address with a different query string still matches the listing. The reason lies in how Claude compares a connector's address with directory listings: it doesn't use the query string. Embedded sites here are websites shown in an `<iframe>` inside the app's view.